**I always assumed `SKILL.md` was injected into the system prompt when a session starts. Am I wrong about how Agent Skills load?**

Partly. The system prompt does get something from every Skill at startup, but only the metadata: the `name` and `description` fields from each Skill's YAML frontmatter, the metadata block in `SKILL.md`. The rest of `SKILL.md` is not pre-loaded, and neither are the Skill's other files.

Those files stay on the filesystem. Claude reads them on demand with bash Read tools, opening `SKILL.md` when the Skill becomes relevant and further files only as needed. This is why `name` and `description` deserve care: Claude uses them when determining whether to trigger the Skill for the current task.